`settings` is the body parameter of the Claude Tag Update Slack Workspace endpoint (`POST /v1/organizations/claude_tag/slack_workspaces/{id}`, beta, Claude API). Its type is `BetaClaudeTagSettingsUpdate`, and it holds the settings to change. Because the update is partial, any setting missing from this object stays as it is, and one sent as null is cleared so the workspace inherits it.

```json
{
  "settings": {
    "enabled": true,
    "instructions": "Keep replies short."
  }
}
```